**Zoho Sprints MCP connector: the data it works with**

The Zoho Sprints MCP connector, an entry in the Claude marketplace on claude.com, lets AI assistants handle agile project management through natural language. Its listing states what the connector can work with: projects, sprints, work items, users and related project data. Four kinds of data are named individually, and the phrase "related project data" covers the rest without the listing itemizing it.